A test that only checks for API errors can miss two bugs after Claude summarizes a conversation. Forgetting to include the summary in a later request may raise nothing, while Claude goes without the summary. Keeping already summarized messages behind it may raise nothing either, and Claude is sent that material a second time. Inspect the outgoing `messages` instead: the `compaction` block should be present and the summarized messages gone. Both bugs are silent swap mistakes in on-demand compaction, the Claude API beta under `compact-2026-09-04`.